A `400` error on a Claude Platform usage or cost report that groups with `group_by[]=claude_project_id` or `group_by[]=tags.claude_project[cost_code]` can mean that the request broke a grouping limit. Those limits cover either grouping alone or both together. Using only filters, such as `claude_project_ids[]` or `tags[claude_project][cost_code][]`, keeps a Usage and Cost Analytics API request outside the limits on grouping by project or project tag. Project and project tag reporting is beta (`analytics-usage-cost-2026-08-24`).